**Comparing the Five Capabilities of LlamaParse**

LlamaParse, available as a plugin in the Claude marketplace, lists five document-understanding capabilities. They differ in what must be defined beforehand and in what comes back.

| Capability | Works on | Result |
|---|---|---|
| Parse | An entire document | Structured markdown, JSON, or HTML |
| Extract | A long document and a defined schema | Only the relevant information |
| Index and search | A set of documents | Files, matches, or retrieved content |
| Classify | Documents | Assignment to known types |
| Split | A document's pages | Individual pre-defined sections |

**Parse versus extract.** Parsing covers the whole document and prepares it for downstream agentic reasoning. Extraction narrows the output to the information that a schema specifies.

**Classify versus split.** Both rely on categories that exist in advance. Classification sorts documents into types that are already known, whereas splitting works inside one document and divides its pages into sections set beforehand.

**Index and search versus the rest.** This capability reaches across many documents through filesystem-style tools. The plugin's listing does not describe its tools individually, but four names line up with the four search operations:

- Locating relevant files: `findFilesInIndex`
- Grepping, or searching text, for pattern matches: `grepFileFromIndex`
- Reading a file in full: `readFileFromIndex`
- Running hybrid retrieval: `retrieveFromIndex`

Four more index tools accompany them in the LlamaParse plugin for Claude: `createIndex`, `syncIndex`, `getIndexStatus`, and `listIndexes`. That makes eight tools with an index in their name.